At a crop-forecasting startup, the founder administers the Claude organization and an infrastructure engineer runs the machines. A credential shared by one cluster and one standalone server has turned up in a screenshot, and each person assumes that the other issues the replacement.

In Claude Enterprise, the exposed item is an MCP tunnel connect token, the credential that clusters and hosts use to connect, and the work is split by role. The Owner (Owner or Primary Owner) opens the tunnel's page from **Organization settings > Tunnels** in claude.ai. After the leaked token is revoked and the certificates and tokens are checked, the Owner creates a token under **Connect tokens** for each cluster or host that used it, so two here. The Owner sends them through the company's secrets manager. The engineer who runs the tunnel stack then deploys each one.